The MCP tunnel client in Claude Enterprise connects over WebSocket to `elm.relay.anthropic.com` and `maple.relay.anthropic.com`, and all calls share the connection. A forward proxy that inspects those hostnames must allow the WebSocket upgrade over HTTP/1.1 and pass the `Authorization` and `X-Relay-*` headers unchanged. It must also allow binary messages of up to 128 KiB and forward each binary message, ping, and pong with no added delay.